**How can I see who changed retention or when data was deleted?**

*Some old projects are gone from our Claude Enterprise workspace, and I suspect our retention settings were changed. Is there a record somewhere, or did we need to switch on tracking for that first?*

Look in the audit logs. On a Claude Enterprise plan, all retention-related actions and changes are tracked there automatically. You can access these logs to monitor two kinds of activity: changes to the retention settings, which control how long chats and projects are stored, and data deletion events. The logs can help you check whether a settings change lines up with the missing projects. They won't restore anything, though, since data past its retention period is permanently deleted and cannot be recovered.